A law school reference librarian, Owen, keeps getting asked whether the case citations in students' AI-assisted study notes can be traced to anything real. He wants to know where those citations are pulled from.

For students using the law-student plugin in Anthropic's claude-for-legal repository, the answer depends on its legal research connectors. CourtListener provides U.S. court opinions, PACER dockets and citation verification. Descrybe provides primary-law search, citation treatment and quoted-language verification. A citation retrieved through either connector is tagged with its source and can be traced back. The plugin's README says these connectors are "the difference between a verified citation and a citation you have to check." Owen can tell students to look at each tag: a CourtListener or Descrybe tag shows where the citation was retrieved, while `[verify]` or `[verify-pinpoint]` means it still needs checking against a primary source.